Some JWT libraries display a one-element array as if it were a plain string, which makes raw text comparison unreliable when verifying where a Claude Tag identity token was addressed. The safer route is the library's built-in audience option. The claim in question is `aud`, always a JSON array with one entry, identifying the gateway, cloud provider or authorization server that receives the token. It does not identify the organization, so passing the audience check never removes the need to check the token's subject.